When work in Claude Code should happen in an isolated git worktree, Claude can create one and switch into it with a single tool. If a worktree already exists, Claude can switch into that one instead. Both cases are handled by `EnterWorktree`, which is also the exact string for this tool in permission rules, subagent tool lists and hook matchers.